**I'm setting up columns for clause language in a corporate-legal tabular review. What's the difference between verbatim, classify and free?**

These are three of the column types in the `tabular-review` skill of the `corporate-legal` plugin in Anthropic's `anthropics/claude-for-legal` repository. A `verbatim` column returns an exact, character-for-character quote, and it fits defined terms and operative clause language. A `classify` column returns one value from a fixed list that you define, such as yes/no, present/absent, or clause variants like "sole consent" / "consent not unreasonably withheld" / "silent". A `free` column returns a short free-text summary. The skill says to use `free` sparingly, only when the other types don't fit, because it is the type that drifts.